**Q: Our settings export shows `claude_science_enabled` as false. So nobody in the org can touch Claude Science, right?**

Not necessarily. That Boolean comes from the Compliance API endpoint `GET /v1/compliance/organizations/{organization_id}/settings`, and it reports one thing: whether the standalone Claude Science desktop app is on. A false value tells you the desktop app is off, but members might still be able to use Claude Science in Claude. Don't treat the flag as proof that Claude Science is unavailable everywhere.

The same endpoint returns several other Boolean settings for the standalone desktop app. Its values are effective settings, meaning the enforced state after all policies are applied, which may differ from what the admin console shows.